**For a newly created API key, I figured that keys in our default workspace get reported as organization-wide in the Claude Compliance API. True?**

That isn't how the `scope` field works. On a `platform_api_key_created` activity from `GET /v1/compliance/activities`, `scope` says where the key belongs, and it has two shapes. A key that belongs to one workspace includes that workspace's ID, even when the workspace is the organization's default:

```json
{"type": "workspace", "workspace_id": "wrkspc_..."}
```

The organization shape is for an identity-linked key (one that acts as a user or service account) that has no workspace:

```json
{"type": "organization"}
```

Older records need care. `scope` may be absent on activities recorded before the field was introduced, so a missing value tells you neither of these things.